Millions of children a year take part in programs, running from early literacy through vocational training, that are offered in nearly every Indian state and have been adopted in more than 30 countries. The organization behind them is Pratham, an education nonprofit. The Claude customer case study about Pratham ranks it among the largest such nonprofits in the world and dates its founding in India to 30 years ago.